**Removing a group's Claude Code managed settings**

*We gave one RBAC group its own Claude Code managed settings and now want them gone. How do I do that in Python?*

Call `delete` with the ID of that RBAC (role-based access control) group. In the Anthropic Python SDK the method is in the beta organization namespace:

```python
deleted = client.beta.organization.claude_code.managed_settings.rbac_groups.delete(rbac_group_id)
```

The request it makes is DELETE /v1/organizations/claude_code/managed_settings/rbac_groups/{rbac_group_id}, and `rbac_group_id` is the only argument. What comes back is a `BetaDeletedClaudeCodeRBACGroupManagedSettings` object. That is a separate type from `BetaClaudeCodeRBACGroupManagedSettings`, which the `retrieve` and `set` methods on the same resource return, so annotate the result of a delete accordingly.